When Claude should be free to skip an argument of a custom tool written with the TypeScript Claude Agent SDK, the tool's Zod schema has to allow it and the handler has to cope with the missing value. The handler covers the gap with `args.hours ?? 12`, and the permission to omit the field comes from chaining Zod's `.optional()` method onto it.

```typescript
import { tool } from "@anthropic-ai/claude-agent-sdk";
import { z } from "zod";

const getPrecipitationChance = tool(
  "get_precipitation_chance",
  "Get the hourly precipitation probability for a location",
  {
    latitude: z.number(),
    longitude: z.number(),
    hours: z
      .number()
      .int()
      .min(1)
      .max(24)
      .optional()
      .describe("How many hours of forecast to return")
  },
  async (args) => {
    const hours = args.hours ?? 12;
    return { content: [{ type: "text", text: `Next ${hours} hours: ...` }] };
  }
);
```